# How to connect Sentry to Claude Code and sign in with OAuth

Remote Model Context Protocol (MCP) servers that use the HTTP or SSE transport and OAuth 2.0 need a sign-in before Claude Code can use them. You have two ways to do it: `/mcp` in an interactive session, or `claude mcp login <name>` in your shell. Two exceptions apply. Some servers require pre-configured credentials first, and some Anthropic-hosted connectors are connected on claude.ai instead. The steps below use the in-session route with Sentry's server.

**1. Add the server from your shell.**

```bash
claude mcp add --transport http sentry https://mcp.sentry.dev/mcp
```

Skip this step if you added `sentry` earlier. Repeating a name at the same scope fails with `MCP server sentry already exists in local config`.

**2. Open the server list.** At the Claude Code prompt, type:

```text
/mcp
```

**3. Log in through your browser.** Follow the steps that the browser shows.

**If the browser step goes wrong.** When no browser window opens by itself, copy the URL that Claude Code provides and open it manually. A different problem can occur after you authenticate: the redirect may fail with a connection error. In that case, take the full callback URL from the browser's address bar and paste it into the URL prompt that appears in Claude Code.

**After sign-in.** Claude Code stores the authentication tokens securely and refreshes them automatically.